**I left a huge chat open in Claude's VS Code extension over lunch. What gets sent when I come back and type again?**

That depends on the conversation's size and how long it sat. A feature called idle compaction summarizes any conversation of 200K tokens or more once it has been idle for about an hour. The summary matters when the prompt cache has expired in the meantime: in that case your next message sends the summary instead of the whole conversation. Both conditions apply to the summarizing step, the 200K-token size and roughly an hour without activity. The Claude changelog describes this behavior for the VS Code extension and for Claude Desktop's Code tab.